**Two questions that decide whether thinking code has to change**

To find out whether a Claude API integration is affected, look first at the request body: does it contain `budget_tokens`, with `thinking.type` equal to `"enabled"`? That combination is extended thinking. Next, look at the model. If the code targets Claude Sonnet 4.6 or Claude Opus 4.6, it relies on a mode that runs today but is deprecated there. If a switch to Claude 4.7 or a later model is planned, the mode is rejected outright. A yes to the first question plus either model situation means the code should migrate to adaptive thinking.